**Three reminder strings for one on/off switch: when does each get sent?**

*I'm reading Anthropic's Python orchestration mode example for the Claude API and can't work out the timing.*

Each string has its own schedule, and all three travel as mid-conversation system messages, which your model and platform must support.

- `MODE_ENTER` is the full text. It goes out once, when orchestration mode (default fan-out to parallel subagents) turns on.
- `MODE_REFRESH` is a one-line refresher. It is re-sent only after several user turns have passed.
- `MODE_EXIT` is the exit notice. It goes out once, when the mode turns off.

A constant sets the refresher's interval:

```python
TURNS_BETWEEN_REFRESHERS = 10
```

The full text is not repeated on later turns; the refresher is the only recurring message.